Anthropic's single-agent-loop-kit tool spec template, `skill/templates/tool_spec.md`, is a form with eight fields, in this order:

1. What the user wants when this gets called
2. Description the agent sees
3. Inputs, as a table with Name, Type and Notes columns
4. APIs it wraps, in call order
5. Preconditions checked inside the tool, with the message returned when one fails
6. Returns
7. Changes something? (yes or no)
8. Replaces

The form is completed before the tool's code is written.